**A colleague says parsing `tool_use` blocks by hand is the only way to use tools with Claude. True?**

*I'd love to avoid that plumbing if I can.*

Your colleague is describing one of two options. The Claude SDK includes a tool runner, which runs your tools and sends their results back for you. The other option is your own code: it reads each `tool_use` block (Claude's request to call a tool), runs the tool, and returns a `tool_result` block with the outcome, errors included.

Choose by how much control you need. Hand-written handling is meant for cases that call for custom control over tool execution. Without that need, use the tool runner and skip the plumbing.